Starting a spreadsheet script with a package installation is a step Claude is told to skip. The instruction is to go straight to the imports and to reach for `pip install` only after something turns out to be absent, meaning a failed import or a `markitdown` command that cannot be found. The reasoning, as stated in Anthropic's xlsx skill from the anthropics/skills repository, is that its three tools, `openpyxl`, `pandas` and `markitdown`, already come installed.